`AsyncTransport` and `ProxiesDict` are on the list of exports renamed or removed in `anthropic` Python SDK 1.x, in the case where they are imported from the private module `anthropic._types`. A 0.x codebase with a line like this one needs checking during the upgrade:

```python
from anthropic._types import AsyncTransport, ProxiesDict
```

Searching for either name with `rg -n -F` adds these imports to the list of places to review.